Clara codes on a train where the connection keeps dropping. She has been watching her Claude Code terminal so that she can restart a long task by hand each time a request fails.

With the `/goal` command, which keeps Claude working toward a completion condition, she can watch less closely. In an interactive session on Claude Code v2.1.269 or later, a failure that tends to clear on its own, such as an overloaded server or a dropped connection, leaves the goal set and leads to an automatic retry. Claude Code prints a notice starting with `Goal still active` that shows the wait before the next attempt.

The retries are limited. After three automatic retries, the goal pauses instead. If a long tunnel uses them up, Clara can send a message to start the next turn.